**I assumed I always have to write my own summarization prompt for compaction with Claude Fable 5.1. True?**

Only when you compact on the client side. Compaction means condensing a long conversation into a summary so that work can continue from it. Claude Fable 5.1 responds well when it is told explicitly what that summary has to retain, and server-side compaction on the Claude API already tells it.

If your own code requests the summary, the instruction is yours to supply. Spell out what must survive, such as decisions, constraints, open items, and exact details. Missing instructions are the thing to fix when client-side summaries from Claude Fable 5.1 lose constraints, decisions, or precise values.